Homebuyers using a real-estate app ask about school ratings, property taxes and commute times for the same address. Each lookup is a separate tool and none depends on another, so the developer wants Claude to request them together and cut down the back-and-forth.

Parallel tool use on the Claude API covers this: one response carries several tool calls. Claude 4 and later models already make such calls by default when a request benefits from multiple tools, and a single sentence in the system prompt makes the behavior more likely. For those models, add:

```text
For maximum efficiency, whenever you need to perform multiple independent operations, invoke all relevant tools simultaneously rather than sequentially.
```

The sentence targets independent operations, which describes these three lookups. The app then returns one `tool_result` for each call, all together in the next user message.